**Q: I heard the Zoom plugin for Claude has a write-up of Zoom's Team Chat sample apps. I assume those come in a mix of languages, Python included?**

No, every sample it covers is written in Node.js. The write-up is a reference file called `samples.md`, located at `partner-built/zoom-plugin/skills/team-chat/references/samples.md` in Anthropic's knowledge-work-plugins repository on GitHub. It belongs to the team-chat skill of the Zoom plugin, a Claude plugin for planning, building and debugging Zoom integrations. The file analyzes 10 official Zoom Team Chat sample applications and pulls out their patterns and best practices. Its overview table gives each sample a language, a complexity rating and a note on what it is best for, and the language column reads Node.js in all 10 rows.